# Reference briefing: `BetaExternalStorageFailedCheck`

In the Claude API's External Storage beta, an organization registers a bucket from its own cloud account, and that storage goes through verification. Each check that the verification fails is described by one `BetaExternalStorageFailedCheck` object with three fields.

## `check`

This field names the check that failed, such as `versioning`. It is a bare name that carries no data, and its purpose is to let code branch. The API lists 36 values. Among them are `already_registered`, `assume_role`, `bucket_empty`, `bucket_policy`, `default_encryption`, `kms_key_refused`, `lifecycle_rules`, `object_lock`, `ownership_enforced`, `public_access_block`, `region`, `replication` and `versioning`, along with trust checks such as `trust_ingest_role`, `trust_read_role` and `trust_verify_role`. The value `other` stands in for a check that the API does not name, and new names may be added to the list.

## `message`

A string that states, in plain words, what failed and how to fix it.

## `role`

This field points to the part of the organization's access grant that the check is about. What it refers to depends on the cloud provider. On AWS it is one of the IAM roles that the organization's setup created. On Google Cloud it is the grant to one of Anthropic's service accounts. When a check is not about any such part, the field is `null`.

The listed values are `ingest`, `maintenance`, `media_erasure`, `read`, `transcripts`, `transcripts_verify` and `verify`, in addition to `null`. As with `check`, further names may be added.